**Our responses are short and nicely formatted. Does that make Claude's output "limited" for classification?**

The test is about range: can end customers (your own customers) get back whatever they ask for? When they can have Claude produce almost anything, such as code, essays, or a video of any scene, the output is open-ended. When they receive only what your product allows, such as listings from your catalog or answers about their own bookings, it is limited.

Try asking your feature for an essay or a script and see whether it comes back. Output is one half of the promptable or non-promptable classification used for Enterprise Frontier Safeguards (EFS) and, on certain models, zero data retention (ZDR). Limited output makes an offering non-promptable only if your product enforces the limit.